`usage` is an object in the standard Claude API response format, and responses from Claude in Microsoft Foundry contain it because they follow that format. The response body is therefore shaped as it is on the Claude API. Foundry's HTTP response headers carry the request identifiers `request-id` and `apim-request-id`, which are meant for debugging and tracing.